A corporate development manager applies a comma number format across a sheet and notices that a column heading now reads 2,024. The spreadsheet has treated the year as a quantity, and he wants the headings to stay readable.

Rule 4 of the datapack-builder skill in Anthropic's Investment Banking plugin exists to prevent this comma insertion. It tells Claude to store years in text format or a custom format, so that Excel does not display a year as 2,024. The rule shows how years should appear:

```
2020, 2021, 2022, 2023A, 2024E
```

A year may therefore stand alone, as in 2022, or carry a letter suffix, as in 2023A and 2024E. In his sheet, the fix is to give the year headings text or custom format in place of the comma number format.